Tomás streams product descriptions from Claude into a shop's editing tool. Now and then a description stops mid-thought, yet his code raised no error and logged nothing unusual.

A Messages API stream can end without any error and still leave the reply incomplete, so he needs to check why Claude stopped. In the Anthropic Python SDK, the reply's `stop_reason` is available from `stream.get_final_message()` once the loop over `stream.text_stream` has ended:

```python
with client.messages.stream(...) as stream:
    for text in stream.text_stream:
        print(text, end="", flush=True)
    stop_reason = stream.get_final_message().stop_reason
```

In this code `client` is an `anthropic.Anthropic()` client, and `...` stands for the `model`, `max_tokens` and `messages` arguments. A value of `end_turn` means Claude finished the description, while `max_tokens` means the reply ran into the length limit that Tomás set in the request and is incomplete.